The status codes `401` and `403` call for separate checks on Claude in Microsoft Foundry. For `401 Unauthorized` or the message `Invalid API key`, verify that the API key is correct, or, with Microsoft Entra ID, that the access token is valid and unexpired. For `403 Forbidden`, the Azure account might lack the necessary permissions, so confirm that it has an appropriate Azure role-based access control (RBAC) role, for example **Foundry User** or **Cognitive Services User**.